Reviewing a prototype for a museum's event app, a product manager counts several unrelated typefaces and no clear lead among them. She wants to tell Claude how to anchor the lettering for the next version and where to get it.

Anthropic's archived repository `anthropics/riv2025-long-horizon-coding-agent-demo` includes a prompt guide, `FRONTEND_AESTHETICS_GUIDE.md`, whose `<use_interesting_fonts>` block ends with two instructions that address both points:

```
Choose one distinctive typeface as the primary voice, and design the app from there. Load fonts using Google Fonts.
```

Under this guidance the typeface comes first. Claude is told to pick a single distinctive one to lead the app and to let the rest of the design follow from that choice. The block also settles the practical question of delivery by naming Google Fonts as the way to load fonts.